**Is there a public list of companies that build their products on Claude?**

Yes. Anthropic keeps a page on claude.com called "Powered by Claude", at claude.com/partners/powered-by-claude, which it describes as "A curated list of businesses that use Claude to build better, faster, and safer." Each entry gives a short description of the company or its product and tags it with one or more categories, such as Cybersecurity, Coding tools, Business intelligence or Data and analytics. Trail of Bits, Triple Whale, Uptycs and Vanta are among the businesses included. Trail of Bits, Uptycs and Vanta carry the Cybersecurity tag, while Triple Whale appears under Business intelligence.